**Users stare at an empty chat window before Claude's reply begins. I see some models can skip only the thinking at the start. Would that help?**

It might, under one condition. Turning off only up-front thinking, which some Claude models accept at some effort levels on the Claude API, is a lever on time to first visible output: the wait until the user sees anything. It helps only where replies would otherwise open with a long think. If your replies already begin after little or no thinking, there is nothing for the setting to remove. It can also cost quality, so check how your replies actually open, then test the change on your eval.